**Why does my computer-use agent get more expensive the longer it runs?**

Screenshots are the main cause described in the computer-use-best-practices quickstart, part of Anthropic's claude-quickstarts GitHub repository. A trajectory, meaning the running history of an agent's turns, gains a screenshot on almost every turn, and its README puts each one at roughly 1,500 input tokens. After 30 turns the images alone come to about 45k tokens, and that history is sent again, and paid for again, on every API call.

The demo limits this cost in two ways. Prompt caching lets the API serve the unchanged start of a request from cache, and image pruning bounds how many old screenshots stay in the history.